**Q: I've run the Claude Code self-hosted runner for a while and now want autoscaling. Can I reuse my usual flags with the orchestrator?**

Five of them carry over. The `claude self-hosted-runner orchestrator` subcommand, which spawns on-demand runners as sessions queue, accepts `--api-url`, `--environment-secret-file`, `--hooks-dir`, `--health-port`, and `--log-level`. Their defaults match the runner's, and where the runner's flag has an environment variable, the orchestrator reads the same one.

The exception is `--hooks-dir`. The orchestrator requires it, and the directory has to contain a `spawn-runner` hook, which the orchestrator runs to start runners. Beyond those five, the orchestrator has flags of its own, such as `--min-idle` and `--hook-timeout`. Self-hosted environments are in public beta on Team and Enterprise plans.